**Q: Is there a setting on the coordinator that makes its subagents use a smaller model in Claude Managed Agents, or is it more involved?**

The way to do it is a second agent. Create it on a smaller current-generation model, with a narrow `system` prompt and only the tools it needs, then list it in the coordinator's roster next to `{"type": "self"}`. In Python (beta):

```python
worker = client.beta.agents.create(
    name="Web researcher",
    model="claude-haiku-5-5",
    system="Answer exactly the question you are given. Report concise findings with a source URL or file path for every claim.",
    tools=[{"type": "agent_toolset_20260401",
            "default_config": {"enabled": False, "permission_policy": {"type": "auto"}},
            "configs": [{"name": n, "enabled": True} for n in ("read", "glob", "grep", "web_fetch", "web_search")]}],
)
```

In the coordinator's `multiagent` block, the `subagents` roster becomes `"predefined_agents": [worker.id, {"type": "self"}]`. The coordinator can then send reading to the worker and still spawn a copy of itself.